**When a Claude Code span's tokens exceed a single event's**

One model request in Claude Code can produce multiple `api_request` telemetry events when it takes several attempts. Comparing any one of those events with the beta trace may then show mismatched token numbers, because from v2.1.349 the span adds up each token count over all of the request's logged events. The span that carries these summed counts is `claude_code.llm_request`.